**Q: A colleague says Claude Code sends our code through third-party servers and that it all becomes training data. We're on an Enterprise agreement. Is he right?**

He's mistaken on both points, going by the launch announcement in Anthropic's Claude Code communications kit. It states that Claude Code runs on your machine and talks directly to Anthropic's API, with no third-party servers in the loop. It also asks before editing files or running commands.

On training, the announcement says that under the organization's Enterprise agreement, Anthropic does not use its code or prompts to train models. That statement is tied to the Enterprise agreement, so keep the condition when you repeat it. For details, point your colleague to the Data Usage and Security pages that the announcement links.